The published caching range for Claude agent loops is a several-fold cost reduction, reached at high cache hit rates. An agent loop resends its growing conversation on every turn, and prompt caching reprices the cached part at the model's cache-read rate. In a Claude API cost review the range works as a sanity bound: the estimated caching ceiling, meaning the most caching could save, is compared against it. Current figures appear on Anthropic's Cost Optimization page.